**Q: I have cluster access but I'm not an admin in claude.ai. Can I replace our Claude Enterprise MCP tunnel's certificate authority on my own?**

Not entirely. Every certificate authority (CA) replacement needs an Owner, meaning someone with the Owner or Primary Owner role, who opens the tunnel's page from **Organization settings > Tunnels** in claude.ai. Line that person up before you start.

On your side, you need a terminal with OpenSSL 3 and access to each install of the tunnel. If you'll run `helm upgrade`, have the chart version and digest ready, either from your records or recovered. The tunnel also needs room for one more CA, since it's limited to two.